**Q: Is the MCP skills effort a competitor to the Agent Skills standard at agentskills.io? It looks like two camps doing the same thing separately.**

They aren't working in isolation. The Skills Over MCP Working Group, which defines how agent skills are discovered, distributed, and consumed through the Model Context Protocol (MCP), lists the Agent Skills spec at agentskills.io among the external projects it coordinates with. That coordination covers two topics: content format and well-known URI discovery.

FastMCP and PydanticAI are also among the external projects the group coordinates with. Working with outside projects is explicitly in the group's scope as a cross-cutting concern, alongside its coordination with MCP's own Registry WG, Agents IG, and Progressive Disclosure WG.